**Q: I'm new to MCP and about to write the parser for the discovery reply. What does a server actually send back?**

Under the Model Context Protocol (MCP) specification version 2026-07-28, a server answers `server/discover` with its supported protocol versions, capabilities and identity. A reply looks like this:

```json
{
  "jsonrpc": "2.0",
  "id": "discover-1",
  "result": {
    "resultType": "complete",
    "supportedVersions": ["2026-07-28"],
    "capabilities": {
      "tools": {},
      "resources": {}
    },
    "_meta": {
      "io.modelcontextprotocol/serverInfo": {
        "name": "ExampleServer",
        "version": "1.0.0"
      }
    },
    "instructions": "This server provides weather and resource utilities.",
    "ttlMs": 3600000,
    "cacheScope": "public"
  }
}
```

This example server supports one protocol version and offers tools and resources. Your parser should tolerate a missing `instructions` field, which is optional. It should also tolerate a missing `serverInfo`, because servers SHOULD include that field but are not strictly required to.